The federation environment variables tell the Anthropic SDKs and the `ant` CLI how a CI job authenticates to the Admin API. `ANTHROPIC_FEDERATION_RULE_ID` names the `org:admin` federation rule, and `ANTHROPIC_ORGANIZATION_ID` holds the organization UUID. The identity JWT comes from a path in `ANTHROPIC_IDENTITY_TOKEN_FILE` or, alternatively, from `ANTHROPIC_IDENTITY_TOKEN`. Only `ANTHROPIC_SERVICE_ACCOUNT_ID`, the rule's target service account, is optional.

```bash
export ANTHROPIC_FEDERATION_RULE_ID=fdrl_...
export ANTHROPIC_ORGANIZATION_ID=<org-uuid>
export ANTHROPIC_SERVICE_ACCOUNT_ID=svac_...       # optional
export ANTHROPIC_IDENTITY_TOKEN_FILE=/path/to/jwt  # or ANTHROPIC_IDENTITY_TOKEN
```